**How to answer parallel tool calls with the Claude API Python SDK**

Parallel tool use is the default in the Messages API: a single response might request several tools, and each request is a separate `tool_use` block. Code that reads only the first block would miss the others.

1. Confirm that `stop_reason` is `tool_use`, which signals one or more calls.
2. From each `tool_use` block, take `name` (the tool), `input` (the object of arguments) and `id` (the block's unique identifier).
3. Run the matching function in your code base.
4. Append an `assistant` message with the response's `content`, unmodified.
5. Append a `user` message with a `tool_result` for every block, setting `tool_use_id` to that block's `id`, and send a new request.

Below, `tools` is your list of tool definitions, and `run_tool` is your own function that returns a string:

```python
import anthropic

client = anthropic.Anthropic()
messages = [{"role": "user", "content": "What's the weather in Paris and Rome?"}]

response = client.messages.create(
    model="claude-opus-5-6", max_tokens=1024, tools=tools, messages=messages
)

if response.stop_reason == "tool_use":
    results = [
        {
            "type": "tool_result",
            "tool_use_id": block.id,
            "content": run_tool(block.name, block.input),
        }
        for block in response.content
        if block.type == "tool_use"
    ]
    messages.append({"role": "assistant", "content": response.content})
    messages.append({"role": "user", "content": results})
    response = client.messages.create(
        model="claude-opus-5-6", max_tokens=1024, tools=tools, messages=messages
    )
```

To handle calls one at a time, pass `tool_choice={"type": "auto", "disable_parallel_tool_use": True}`. The flag lives inside `tool_choice`, and with `auto` it caps each response at one tool call. Of the four `tool_choice` types, `auto` leaves the decision to the model, `any` and `tool` force a call, and `none` prevents calls. Claude Opus 5.6 rejects `any` and `tool` with a 400 error.